A data analyst fetches a batch of meeting notes each week, and her script breaks whenever one note has been deleted. She needs to match each reply to what she asked for and spot the failures.

Glean's `POST /rest/api/v1/getdocuments`, documented in the enterprise-search skill of Anthropic's anthropics/claude-tag-plugins repository, returns `documents` as an object keyed by the requested id or url. Each value is the Document object directly, with no wrapper around it. When a document is missing or not visible to the caller, its value is an error entry instead, and `error` is a plain string:

```json
{"error": "Document not found"}
```

An error entry therefore does not prove deletion, since a document she cannot see produces one too. Her script should check `error` before reading content:

```bash
jq -r '.documents["12345"] |
      if .error then "ERROR: \(.error)"
      else .content.fullTextList | join("\n")
      end'
```